`operation` takes one of three values on a memory version, the immutable snapshot that Claude Managed Agents memory stores (public beta) record for each mutation of a stored text file.

| Value | Triggering call |
| --- | --- |
| `"created"` | `memories.create` at a new path |
| `"modified"` | `memories.update` changing `content`, `path`, or both |
| `"deleted"` | `memories.delete` |

An agent's write to the mounted store directory is also labeled `"modified"`.